# Worked example: revising `research-helper` on Claude.ai with skill-creator

Suppose a Claude.ai user has an installed skill called `research-helper` and asks Claude to improve it. The skill-creator skill, found in the anthropics/claude-plugins-official repository, directs what happens.

Claude begins by treating the request as an update. It notes the directory name and the `name` field in the SKILL.md frontmatter and leaves both as they are, so the eventual output will be `research-helper.skill`. Renaming it `research-helper-v2` is what skill-creator says not to do.

The installed location may be read-only, so Claude does not edit in place. Following the `/tmp/skill-name/` pattern, it copies the folder to `/tmp/research-helper/` and makes every change there.

Next comes the usual cycle of draft, test, review, improve and repeat, which skill-creator keeps intact on Claude.ai even though the lack of subagents alters how some parts are carried out. If there are three test prompts, Claude cannot launch them in parallel. It reads the edited SKILL.md, follows it to complete the first prompt, and then does the same for the second and the third. No baseline runs are made. Claude wrote the edits and is also the one using them, with full context, which skill-creator regards as less rigorous than independent subagents. The check is still considered useful, and the user's review makes up for the weakness.

When the user is satisfied, Claude packages from the copy in `/tmp/`. If it packages manually, it stages the file in `/tmp/` and copies it to the output directory afterward, since permissions may block a direct write.